The MCP Core Primitives Working Group, a Model Context Protocol community group, currently concentrates on tool results, meaning what an MCP tool call returns. Its charter of 2026-11-11 divides that focus into three problems. Shape concerns how the result contract mixes format and audience. Stability concerns whether a result type stays the same. Audience concerns who or what the returned data is meant for.